**Troubleshooting: writes that fail inside an allowed path in Anthropic Sandbox Runtime**

A command run through Anthropic Sandbox Runtime (srt) can be refused even where `allowWrite` seems to permit it. The symptom points to the cause.

**"Operation not permitted" on `.bashrc` or `.git/hooks/pre-commit`.** These are mandatory deny paths. srt always blocks writes to them, even with `allowWrite: ["."]` and nothing in `denyWrite`, as defense-in-depth against sandbox escapes and configuration tampering.

**`EBUSY` from `mv` or `rmdir` (Linux).** The directory is pinned: srt makes a mountpoint of every existing ancestor of a write-denied path, a read-denied file or directory, or a masked credential file, up to the allowed write root covering it. With `allowWrite: ["/", "/work"]` and a protected path in `/work`, even `mv /work /work.bak` fails this way. Reads, writes, creation, renames and hard links inside or across the pinned directory are unaffected.

**Leftovers after `rm -rf` of a nested repository (Linux).** The pinned directories and the protected files, such as `.git/hooks`, stay behind.

**`EXDEV` from `ln` or `rename(2)` (Linux).** Under `allowWrite: ["/"]`, pins stop below the top-level directory, which is bound writable over them and acts as a filesystem boundary. Crossing from `/tmp` to `/home` triggers the error; `mv` falls back to copying, and the other two do not.

**`git init` cannot be rerun, or a hook cannot be installed (Linux).** A repository that lacks a `hooks` directory has an empty file in that place while a command runs.

**A git-ignored file or an unreadable directory is blocked (Linux).** The `ripgrep` scan for dangerous files is not blinded by `.gitignore` or `.ignore`, and a directory of your own that it cannot read is denied whole.